A `count_tokens` request on the Claude API may contain `cache_control` blocks, the markers used for prompt caching, a feature that reduces cost and latency by caching prompt prefixes. Their presence doesn't cause any caching here. The endpoint produces its input token estimate without applying caching logic, and caching takes place only during actual message creation.